"What exactly does Anthropic compare in our token?" a teammate asks while documenting a courier company's delivery-note rewriter, which runs in Azure Kubernetes Service (AKS) pods on Entra Workload Identity. The answer lies in the federation rule, the Workload Identity Federation resource that matches the claims of the Microsoft Entra token presented for Claude API access.

```json
"match": {
  "audience": "<APP_ID>",
  "claims": {
    "oid": "9f8e7d6c-1a2b-3c4d-5e6f-...",
    "tid": "<TENANT_ID>"
  }
}
```

This rule checks three values:

- `match.audience` holds, for v2.0 tokens, the client ID (a GUID) of the app registration that represents the Claude API audience. It is copied exactly from the `aud` of a decoded token.
- `match.claims.oid` holds the managed identity's object ID.
- `match.claims.tid` holds the Entra tenant ID.

The token being matched is the Entra-issued one, and the Kubernetes-projected file in the pod is a different token.